**When do I add something to CLAUDE.md, and how long can it get?**

Add a correction the second time Claude makes the same mistake. That is the working rule in Anthropic's AI-native SDLC playbook: "When Claude makes a mistake twice, the correction goes into CLAUDE.md." On length, the playbook's limit is under a page. Claude reads the entire file when a session begins, so anything stale occupies context and gives nothing back. The playbook's sample file for a payments service records such corrections as short lines:

```
## Things Claude gets wrong
- Do not bump dependency versions; the platform team owns them.
- The legacy v1/ package is frozen; changes go in v2/.
```